**The `source` column in earnings-preview-single CSV files**

`source` is a column in the CSV files of the `earnings-preview-single` skill (S&P Global plugin, anthropics/financial-services) that records the exact MCP function call behind each row. In `prices.csv`, rows from one call share an identical value, yet it is written on every row so that it is always available. The subject company's prices come first, then each competitor's as Claude fetches them:

```
ticker,date,close,source
D,2025-02-19,55.67,get_prices_from_identifiers(identifier='D',periodicity='day')
D,2025-02-20,55.82,get_prices_from_identifiers(identifier='D',periodicity='day')
```